Priya maintains a small MCP (Model Context Protocol) server for her team's ticket system. A colleague sent her a one-line test command containing `--method`, and she pasted that flag into the command she normally uses to open the MCP Inspector in the browser. It did not do what her colleague described.

The cause lies in how the MCP Inspector is built. The `mcp-inspector` binary is a launcher. It reads its own flags and forwards every other argument to one of three clients: web, CLI, or TUI (terminal user interface). Each client defines its own flags, so a flag that works in one can be unknown to another. `--method` belongs to the CLI alone, while a command with no mode flag goes to the web client.

Priya needs to select the CLI first:

```bash
mcp-inspector --cli node build/index.js --method tools/list
```